Anthropic's approval of the user profile is the last thing to wait for when a former zero data retention (ZDR) customer moves to Enterprise Frontier Safeguards (EFS) on Claude Platform. Removing the old mark and marking the customer again isn't enough to start rerouting. The platform checks the customer's status and moves their requests to a workspace with EFS on only after the approval has come.